**`AnalyticsToolActionCounts` and `AnalyticsToolActions` (Claude Analytics API)**

`AnalyticsToolActionCounts` is an object in the Claude API's organization Analytics group that holds counts for a single Claude Code tool type. Its `accepted_count` field is the number of tool proposals accepted, and its `rejected_count` field is the number of tool proposals rejected.

```
AnalyticsToolActionCounts object
  accepted_count: number
  rejected_count: number
```

A related object, `AnalyticsToolActions`, gives accepted and rejected counts per tool for Claude Code's file modification tools.